**Q: What exactly does Claude put in the `resource` parameter during connector OAuth? The URL as typed?**

No, it sends a normalized version. Claude includes the RFC 8707 `resource` parameter on both authorization requests and token requests for an MCP connector. The value is the canonical form of your MCP server URL, including any path component. That canonical form has:

* a lowercase scheme and host
* no trailing slash
* no fragment
* no default port

For example, a server URL entered as `https://Your-Server.example.com/mcp/` has the canonical form `https://your-server.example.com/mcp`. The `/mcp` path stays, the host becomes lowercase, and the trailing slash is removed. Your authorization server should issue tokens with this value as the audience.